**Caution** is one of the four results of skill scanning, the check for malicious skills and plugins in Claude Desktop on third-party (3P). It means that the scan found something that could be unsafe but couldn't confirm that the skill or plugin is unsafe. In Claude Desktop 20.3155.0 or later, it can also mean that the skill or plugin contains certain files the scan can't open, such as programs. The user can still use a skill or plugin with this result.